An IT administrator at an investment firm classifies files in Microsoft 365 with labels, and she wants workbooks carrying certain labels kept away from the AI assistant that her analysts use inside Excel. So far she has only emailed everyone a list of files to avoid.

On an Enterprise plan, her organization can block Microsoft Purview sensitivity labels in Claude. Once blocking is on, Claude for Excel, the add-in that brings Claude into Excel, does not work with any workbook that has a blocked label. The rule covers attachments as well: if an analyst attaches a file that carries a blocked label, Claude does not upload it. Claude also declines to work with a workbook whose label it cannot read. Label blocking is available on Enterprise plans, although the add-in itself is also available on Pro, Max and Team.